**Reading a credential's ID before and after rotation**

When a Claude Tag Bundle credential's secret is replaced outside the Claude Tag API, a beta for Claude Enterprise organizations, the Activity Feed's `ccr_agent_proxy_credential_rotated` event reports the credential's `id` on both sides of the change. The earlier value is in `previous_credential_id`, and the later value is in `credential_id`. For adding, updating, or deleting a credential, the events `ccr_agent_proxy_credential_created`, `ccr_agent_proxy_credential_updated`, and `ccr_agent_proxy_credential_deleted` give its `id` in `credential_id`.